Matchers on a Workload Identity Federation rule are the checks a workload's JWT must pass to be exchanged for a Claude API token. There are four: `subject_prefix`, an exact `audience`, a `claims` map of exact values, and a `condition` written in Common Expression Language (CEL). Any combination is allowed, and they act as a logical AND, so Anthropic accepts the JWT only when every configured matcher passes. A rule must set at least one of `subject_prefix`, `claims`, or `condition`; `audience` cannot stand alone.